Municipal bin collection dates live on web pages with no data feed, so a neighborhood app wants Claude to click through them. The Python developer assumed that Anthropic would host the browser, perhaps inside Managed Agents, and is now drawing up the deployment.

Browser use on the Claude API works the other way around. It is a client-side tool: the developer's application runs the browser, and Claude drives it by requesting actions that the application carries out. The deployment therefore needs its own browser. The tool isn't available in Managed Agents.

Supported models are Claude Opus 4.8 and later, Sonnet 5 and later, Haiku 5.5, and Fable and Mythos models, so Claude Haiku 5.5 is a valid pick for this app. The request has one `tools` entry, `{"type": "browser_toolset_20260801"}`. In Python, the starting point is the SDK's browser toolset class (beta).